A release coordinator has to report on testing progress before a launch meeting. The results are recorded in Cucumber Studio, and he wants an AI assistant to pull up the runs, the builds and the environments involved.

For test execution data, the Cucumber Studio MCP server offers six tools. It is a Model Context Protocol (MCP) server in the Claude plugin marketplace, and its listing names test execution monitoring as a feature. The tools are:

```
cucumberstudio_list_test_runs
cucumberstudio_get_test_run
cucumberstudio_get_test_executions
cucumberstudio_list_builds
cucumberstudio_get_build
cucumberstudio_list_execution_environments
```

The names divide them by subject. Test runs have a list tool and a get tool, and builds have the same pair. Test executions are fetched with `cucumberstudio_get_test_executions`, while `cucumberstudio_list_execution_environments` lists execution environments. Together they touch each item on the coordinator's list.